**Q: The map Claude made of my papers is great, but my advisor wants prose. How do I get from the map to actual lit review text?**

Ask Claude to draft the "state of the debate" section using the argument map as the outline. It writes one paragraph per cluster (a group of papers sharing a claim) and one per tension line (a disagreement between camps). A prompt that does this:

```
Draft the "state of the debate" section for my lit review from this map. One paragraph per cluster, then one per tension line.
```

The result is a draft that you edit from there. The paragraphs come from what the map shows, so test the clusters against your own reading first.